# Code review: upgrading a host from TypeScript Claude Agent SDK 0.3.293 to 0.3.300

The pull request bumps the TypeScript Claude Agent SDK version and leaves these lines untouched:

```ts
const options = {
  thinking: { type: 'disabled' },
};

// receives the options given to canUseTool
const hideAlwaysAllow = (o) => o.suppressAlwaysAllowRule === true;
```

**On `thinking`.** Version 0.3.300 changed this setting, and `maxThinkingTokens: 0`, to run as adaptive thinking on models that can't turn thinking off. Please don't assume it always removes thinking.

**On `hideAlwaysAllow`.** The helper relies on 0.3.292, where `canUseTool` options carried `suppressAlwaysAllowRule: true` for connector tools that an organization set to require approval. That change was reverted in 0.3.300, so the helper no longer catches those tools.

Three changes in this range touch code outside the diff:

- **Hooks.** If a PreToolUse or PermissionRequest callback returns `updatedInput`, 0.3.300 validates it like Claude's own input and drops unknown keys. `canUseTool` was left as it was.
- **Server names.** If MCP (Model Context Protocol) server names come from user input, handle a refusal. In 0.3.299, `initialize`, `mcp_set_servers` and `claim_session` began rejecting `__proto__`, `__defineGetter__`, `__defineSetter__`, `__lookupGetter__` and `__lookupSetter__`.
- **MCP results.** Treat parts of `tool_use_result` as possibly missing. Version 0.3.295 left off a result `_meta` over 1,048,576 JSON characters (SDK-server tools excepted) and text blocks' `_meta` totalling over 65,536. For a long result saved to a file, or cut because saving was not possible, text beyond 500,000 characters was dropped with a note of the amount. MCP Apps tools lost `structuredContent` or `_meta` over 8,388,608 JSON characters.